**Agenda: quarterly review of the engineering Agent Skills bundle**

*Attendees:* Skill owners, a security reviewer, the platform lead.
*Subject:* the custom Agent Skills (directories containing `SKILL.md` and bundled files) that engineers use through the Claude API.

**1. Bundle contents (15 minutes).** A role-based bundle should contain only Skills tied to that role's daily workflows, so that each engineer's active set stays focused. Ours covers code review, deployment workflows and incident response. Someone has proposed adding pipeline reporting; that Skill fits the sales bundle, alongside CRM operations and proposal generation, so the recommendation is to decline.

**2. Versioning health (20 minutes).** Each owner reports against the four parts of the strategy:
- Are production requests pinned to specific versions?
- Do development and testing use the latest versions?
- Is there a rollback plan to the last known-good version?
- Is integrity verified with checksums and signed commits?

**3. Test environment correction (10 minutes).** One team pinned its test environment to match production. Testing should follow the latest version, because its job is to validate changes before they are promoted. Pinning is the practice for production.

**4. Request for a fast track (15 minutes).** The incident response owners want wording-only edits to skip review, on the grounds that the Skill is already approved. Prior approval does not lighten the process. Every update is handled as a new deployment with a full security review, and the full evaluation suite runs before the new version is promoted.